Missed refusals in a Claude Managed Agents integration can come from a single-field check. Picture an agent that drafts weekly reports: a safety classifier declines one turn, the session goes idle, and the application logs no refusal because it compared only one value. The field it ignored may have been the sole indicator. Fixing this means accepting `refusal` from either `stop_reason.type` or `stop_details.type`, as in this TypeScript snippet:

```typescript
// Can miss a refusal:
const partial = stop_reason.type === "refusal";

// Covers both signs (stop_details can be null):
const refused = [stop_reason.type, stop_details?.type].includes("refusal");
```